Two agents are on the roadmap at a concert ticketing company. One looks up venue announcements online and summarizes them. The other is an all-round assistant for whatever engineers throw at it. The Go developer wonders whether both should get internet access, just in case.

Claude Platform's Managed Agents answers this per job. The agent toolset's `web_fetch` and `web_search` tools should have `enabled` set to true only when the job as described needs the web. The venue agent qualifies, because reading online announcements is its stated task:

```go
Configs: []anthropic.BetaManagedAgentsAgentToolConfigParamsUnion{
    {OfWebFetch: &anthropic.BetaManagedAgentsWebFetchToolConfigParams{Enabled: anthropic.Bool(true)}},
    {OfWebSearch: &anthropic.BetaManagedAgentsWebSearchToolConfigParams{Enabled: anthropic.Bool(true)}},
},
```

`Configs` is the per-tool settings slice of `anthropic.BetaManagedAgentsAgentToolset20260401Params` in the Go SDK. The all-round assistant has a general-purpose, open-ended job, so both of its entries use `anthropic.Bool(false)`, and the developer tells the engineers how to switch the tools on later.